**Can tres-erp-rule-suggestions design the rules first and let me add the missing accounts afterward?**

No, the order runs the other way. Step 2.5 of this TRES Finance plugin skill is an account gap analysis: Claude compares the accounts that exist in the chart of accounts (CoA) with what the rule engine needs, and flags the missing ones before any rules are designed. The skill's instruction on this point reads, "Only proceed to rule design after the CoA has all needed accounts." Any gaps therefore have to be closed before Claude proposes ERP rules for the organization.